# Rolling out MCP revision 2026-07-28 without interrupting Claude's file transfers

A team that runs several instances of an MCP server may want to enable file transfers for some accounts first. File transfers use the experimental `io.modelcontextprotocol/files` extension, which the server advertises in its `server/discover` response, so the rollout depends on how that method is answered.

Accounts that have the revision see the extension under `capabilities.extensions`. A server that only returns files advertises an empty object (other members of the response are omitted here):

```json
{
  "supportedVersions": ["2026-07-28"],
  "capabilities": {
    "extensions": {
      "io.modelcontextprotocol/files": {}
    }
  }
}
```

If the server accepts uploads, the value becomes `{ "upload": {} }`. In neither case does `download` appear, because that setting belongs to the client.

Normally every account receives the same response. Turning on revision 2026-07-28 account by account is the exception: an account without it gets error `-32022`, sent as a JSON body with HTTP status `400`, with its usable revisions in `data.supported`. Every instance must answer in the same way, and well within two seconds.

The choice of error matters beyond the account that triggered it:

| Response to `server/discover` | Effect on other accounts |
|---|---|
| Error `-32022` | File transfers continue |
| `401` for a missing or expired token | File transfers continue |
| Another error, such as `-32601` | Claude can stop using the extension with the server |

One instance returning another error is enough, and the pause can last about a day after the last such error.